The daily reflection skill is the one Sejal Parikh, Staff Product Manager at HubSpot, would never give up. It pulls from Gmail, Calendar, Fellow, Slack, Google Docs and Linear, and hands back a short end-of-day (EOD) recap with the top follow-ups already drafted in Parikh's voice. Parikh described the skill in Anthropic's Q&A about Claude Cowork, in answer to a question on advice for teams getting started.